**Briefing: How the Claude for Financial Advisors Compliance Checklist Decides Which Rules Apply**

Anthropic's Claude for Financial Advisors plugin includes a compliance skill, and that skill has a reference file called the SEC Compliance Checklist for Client-Facing Content, stored at `skills/compliance/references/sec-compliance-checklist.md`. The file calls itself a snapshot of the rules as of July 2026. For high-stakes reviews, it says to verify against current SEC guidance, naming the sec.gov Marketing Rule FAQ and the Division of Examinations Risk Alerts.

Scope determination is the first step. The sender's firm type decides which rules govern, and the checklist recognizes four types:

- **SEC-registered RIA (registered investment adviser).** Rule 206(4)-1 and Section 206 apply. Rule 206(4)-1 is the Marketing Rule, and it binds advisers registered or required to be registered with the SEC.
- **Dual registrant (RIA plus broker-dealer).** The Marketing Rule and Section 206 both apply, along with FINRA 2210 and Reg BI.
- **State-registered adviser.** Section 206 applies, and the state's own advertising rule governs. The Marketing Rule's checks run as a proxy, and the chief compliance officer (CCO) should check the state's rule.
- **Broker-dealer only.** FINRA 2210 and Reg BI apply. The Marketing Rule's checks and Section 206 are not applicable.

By "the Marketing Rule's checks," the file means its advertisement test and its sections 2–4, which cover the general prohibitions, performance advertising, and testimonials, endorsements and third-party ratings. Section 5, the list of language red flags, applies to every firm type, including a broker-dealer-only firm that skips the Marketing Rule's checks.